**Q: My agent needs the same API token in every session. A memory store persists, so that seems like the convenient spot for it. Any reason not to?**

Don't put it there. Credentials, API keys and tokens must never be stored in Claude Managed Agents memory stores, the public beta feature for keeping text documents across sessions. The persistence you find convenient is the source of the risk: memories are returned verbatim into future contexts, so a key written once is replayed into every later session that mounts the store.

Keep the token in a vault as an `environment_variable` credential, which is the place Managed Agents provides for secrets. If a token has already landed in a store, delete that memory and redact the affected memory versions, the immutable snapshots recorded for each change.